**Trust first: a condition for replacing either CA**

"Trust first" is a condition that applies when you replace either certificate authority (CA) of Claude Code's self-hosted Agent Proxy, the serving CA or the interception CA. It means adding the new CA beside the old one on every runner and checking its fingerprint. It also means replacing the runners that are running before you restart the proxy with the new files, so that each runner starts with both CAs. Replacing a running runner interrupts its sessions.